An IT administrator at a small accounting software firm keeps hearing the same complaint from developers: their command-line coding assistant tries to upgrade itself and fails.

When Claude Code can't update automatically, the troubleshooting guide in Anthropic's anthropics/claude-code-monitoring-guide repository offers two alternatives. The first is its npm permission fix, which creates a user-writable npm prefix for global packages. The core of that fix, after saving the list of existing global packages, is:

```bash
mkdir -p ~/.npm-global
npm config set prefix ~/.npm-global
echo 'export PATH=~/.npm-global/bin:$PATH' >> ~/.bashrc
source ~/.bashrc
npm install -g @anthropic-ai/claude-code
```

Users of zsh edit `~/.zshrc` instead. The second option is to disable the auto-updater with an environment variable:

```bash
export DISABLE_AUTOUPDATER=1
```

She can pick either one. The first addresses permissions, and the second turns automatic updating off.